The administrator of a small field office is away for two weeks, and the office has asked for one product setting to be adjusted. The request lands with Helen, the tenant administrator for the agency's Claude for Government tenant, in which the field office is one organization. She wants to make the change for that office specifically and is wondering whether it has to wait.

It doesn't, because a tenant administrator can open an organization's Config page and act on that organization's behalf. In the Claude for Government admin portal, Helen selects **Switch to org view**, chooses the field office's organization, and goes to **Settings > Config**. The page will be familiar to her: Config works the same way at the organization level as at the tenant level and lists the same settings.